`SANDBOX_CREATE_ARGS` adds extra flags to the `openshell sandbox create` command that `on-work.sh` runs in the NVIDIA OpenShell demo for Claude Managed Agents in anthropics/claude-quickstarts. By default the demo puts no CPU, memory or disk limit on its sandboxes. Passing `--cpu` and `--memory` through this variable adds CPU and memory limits. On rootless Docker without cgroup delegation, however, both flags are accepted and neither is enforced.